Power Digital and ThoughtSpot each used the Claude Marketplace to put part of their Anthropic commitments toward Snowflake, according to a customer spotlight that Anthropic published on September 23, 2026. Snowflake is where the two companies' data lives. It is also one of the companies Anthropic named as offering Claude-powered software that can be bought with a portion of committed Anthropic spend.